**I assumed the Signeasy plugin for Claude was just two or three status lookups. Is it that small?**

No, it is considerably larger. The Signeasy listing in the Claude marketplace names 24 tools, and every one starts with the prefix `signeasy_`. They span signature requests (for example `signeasy_create_signature_request`), contracts (`signeasy_query_contracts`), documents (`signeasy_list_documents`), templates (`signeasy_list_templates`), workspaces (`signeasy_list_workspaces`) and account information (`signeasy_get_account_info`). Status lookups such as `signeasy_list_pending` are part of the set, but they sit beside tools for those other areas, and the shared prefix makes the plugin's tools easy to recognize.